Does a visitor need a Claude account to open an artifact link? Usually not. Signing in is required for docs and sheets, where access is view-only, and an account is likewise needed for legacy artifacts shared from a chat. Certain other artifacts hold back some or all of their content until the visitor signs in. These rules cover sharing by link from a Team or Enterprise organization, which depends on External sharing being on or allowed for that particular artifact.